An accountant preparing for a certification wants to see how her practice tests went and how many cards are waiting for review. Kuliko AI, a plugin in the Claude marketplace that connects a Kuliko study library to Claude, lists tools for both questions. Four relate to quizzes: `get_quiz_questions`, `get_quiz_results`, `get_quiz_status` and `list_quiz_attempts`. For flashcard review it provides `get_flashcard_due_counts`. These tools fit Kuliko's claims that its product tracks progress, uses spaced repetition (reviewing material at intervals over time) and helps a learner focus on what to practice next. The plugin's tool list also includes `get_subscription`, whose name refers to a subscription instead of to study material.